A team runs a writing assistant for novelists, and part of its traffic goes through Google Cloud. Before removing their own code for resending declined prompts, they want to confirm that the platform can do the job for their models in both places.

Server-side fallback, which retries a refused Messages API request on another model inside the same call, is in beta on two platforms: the Claude API and Claude Models on Google Cloud (Anthropic managed). It supports these models:

- claude-fable-5-2
- claude-mythos-5-2
- claude-fable-5-1
- claude-mythos-5-1
- claude-fable-5
- claude-opus-5-6
- claude-opus-5-5
- claude-opus-5
- claude-sonnet-5-6
- claude-sonnet-5-5

If the assistant uses a listed model on either platform, each request sets `fallbacks` and sends the beta `server-side-fallback-2026-07-01`. For an unlisted model or platform, the team uses client-side fallback, where the SDK performs the retry.